A QA tester, Wen, ran a scanning tool over his company's dashboard, got a clean result, and wonders whether the accessibility testing is finished. According to the accessibility-review skill in the Design plugin, from Anthropic's knowledge-work-plugins repository, an automated scan catches only about 30% of issues, and it is the first of five steps.

The skill's testing approach for a WCAG 2.1 AA audit begins with that automated scan. The second step is keyboard-only navigation. The third is screen reader testing with VoiceOver and NVDA. The fourth is color contrast verification. The fifth is zooming to 200% to see whether the layout breaks. Wen has completed step one, so by the skill's figure most issues could still be undetected. He still needs to put the mouse aside, listen to the dashboard through a screen reader, verify the colors and enlarge the page.